Planting a link at a readable path is one way someone might try to reach a file hidden by a read deny. It fails when rules match names rather than targets. Under such matching, the only thing that lifts a `denyRead` on a file is an `allowRead` for exactly that file, and allowing a symlink to it cancels nothing, since that entry refers to the link. Anthropic Sandbox Runtime (srt) applies its read rules this way on Linux.